**Fixing "Couldn't verify your organization's policy for remote control"**

This Claude Code error, which keeps Remote Control (web and mobile access to a local session) turned off, is resolved in order. Restore the network connection first. Next, restart Claude Code if the message tells you to. Then run `/remote-control`, or repeat the command you used. Should the message keep coming back, run:

```bash
claude doctor
```

Its `Organization policy` line states why the policy didn't load.